Four weeks of session history, 28 days to be exact, gets reviewed at the start when a self-hosted Claude Managed Agents deployment begins using risk detection, the feature that reviews agent sessions with Claude Haiku 5.5. An administrator planning for the cost should count the sessions from that whole period, since reviews are billed model calls. The run that reaches back this far is the first check.